A developer running a port across many separate coding sessions worries that each new session will start without knowing the procedure. He would also like something that guides him through the stages.

Two parts of Anthropic's Claude Code Migration Kit address this. `CLAUDE.md` is the operating manual that Claude Code reads when opened in the kit. He copies or `@`-imports it into the target repo's `CLAUDE.md` before the six migration steps begin, so that every session reads it.

The `skill/` directory holds a Claude Code skill that walks those six steps. Installing it is optional. With the kit cloned as `./migration-kit`, he runs:

```
cp -r migration-kit/skill ~/.claude/skills/code-migration
```

He then replaces `[kit path]` inside the installed SKILL.md.